# Forum thread: "How long before the API gives up on my running call?"

**Question.** My agent uses `claude-sonnet-5-5` on the Claude Messages API. I answered a video render call with a `tool_result` block carrying `status: "running"`, and Claude then called the wait tool. What's the timeout, and how do I ask the API which calls are still outstanding?

**Accepted answer.** Neither exists. With async tools, where you acknowledge a slow call immediately and send its outcome later, the API measures no timeout and offers no report of running calls. It doesn't keep a connection open while you wait, either. All it knows about your render is what it can read from the conversation you send.

That leaves four responsibilities in your code:

1. Execute the render.
2. Maintain a record of which calls haven't finished.
3. Do the waiting yourself.
4. Send each result when it becomes available.

The wait tool is yours as well: you declare it in `tools`, and you answer it. Claude Sonnet 5.5 calls it when it has nothing more to do or say until a result comes in.

**Follow-up.** On another run, Claude replied to the user and ended its turn without calling the wait tool. Did that drop the render?

**Reply.** No. Ending the turn is the second way Claude can pause, for example in order to answer the user. After either kind of pause, the render call is still running, and it stays that way until its outcome shows up in a later message. Your loop has to handle both paths, so keep the call in your record and deliver the result once the render completes.